A warranty-lookup service for appliance repair shops relies on a hand-written script: open the manufacturer's page, click the third link, read the table. Each redesign breaks it, and the developer wants the next step chosen from what the page actually shows.

The browser use tool (`browser_toolset_20260801` in the Messages API) works that way. After the application runs a turn's calls in its own browser and sends back the results, a supported model such as `claude-opus-5-6` reads them: page text, accessibility trees, screenshots and tab state. If it needs more, it returns further member tool calls with `stop_reason: "tool_use"`, and the application runs those too. A `read_page` line like `link "Warranty" [ref_4]` lets it click `ref_4` next. Otherwise it replies to the user in text.

Everything a page supplies is untrusted input, and Claude's actions on live pages can have real effects.